For months, Hana has governed her studio's Claude Code tool connections with a pinned chat message: "Please use these, please avoid those." New hires miss it, and she wants the rules to be enforced by configuration.

Claude Code gives administrators three mechanisms for controlling MCP servers, the external tool connections it loads. The `managed-mcp.json` file deploys a fixed set of servers. The `managedMcpServers` managed setting provides servers alongside the ones users add for themselves. The pair `allowedMcpServers` and `deniedMcpServers` filters what users configure.

Hana picks by goal. If everyone should work from the list she deploys, she uses `managed-mcp.json`. Handing everyone a server without taking away their own calls for `managedMcpServers`. Turning "please avoid those" into a block means `deniedMcpServers`. A restriction pattern can use one of these mechanisms or combine several.